**We have several environments on self-hosted Claude Managed Agents (Kubernetes), and I stopped all the dispatchers to switch their proxy before an upgrade from 0.16.0. How do I bring everything back, and who goes first?**

Wait until the new dispatcher settings have applied, with any `.spec.replicas` conflict resolved. Then scale the dispatcher back to one replica:

```bash
kubectl -n cma scale deployment cma-dispatcher --replicas=1
```

Run the command once for each environment, and change only the namespace after `-n`. The deployment name and the replica count stay as shown.

Your own workers and your clients come last, after the dispatchers. Starting a dispatcher before the settings apply is risky, because it can delete sessions' files if its proxy or `ANTHROPIC_BASE_URL` changes while it runs.